Before a contract's changes can be summarized or traced, each document in the chain has to be identified: what type it is, when it was executed, who the parties are, and which provisions it explicitly modifies, adds or deletes. A party that appears for the first time, or a party name that differs between documents, gets flagged. Gathering this information, with the documents taken in chronological order, is the work assigned to Claude by Step 2 ("Read and index") of amendment-history, a skill in the commercial-legal plugin of Anthropic's claude-for-legal repository.